**Q: No scripting, please. How do I stop one workspace from using our own bucket for Enterprise Frontier Safeguards by clicking through the UI?**

A: Open that workspace's **Data retention** page in the Claude Console (https://platform.claude.com/data-controls/retention). For Enterprise Frontier Safeguards (EFS, in beta) customer-owned storage, you have three choices:

- Another bucket under **Sealed Safety Data storage**. Talk to your Anthropic account team before you pick this.
- The **Anthropic managed** card.
- The **Legacy ZDR** (Zero Data Retention) card, if it's listed.

Either card takes the workspace off EFS. Next, check **Safety Case and Transcript storage**, and if it still shows your bucket, change that setting too. Then save. Respond to the workspace's open Safety Cases and wait until they close before you make the change.